**Claude Platform on AWS + Fable 5.2 + SDK fallback?**

*Supported combo? Full model list would help.*

Yes, in beta. Client-side fallback is the Claude SDK middleware that retries a refused request on the next model in a list you set on the client. On Claude Platform on AWS, it's available on the Messages API for nine models. Three are Fable versions: Claude Fable 5.2, Fable 5.1, and Fable 5. Three are Opus versions: Claude Opus 5.6, Opus 5.5, and Opus 5. The remaining three are Claude Sonnet 5.6, Sonnet 5.5, and Haiku 5.5. No Claude Mythos model appears in the list for this platform. Don't reuse the Amazon Bedrock list here, since Claude Platform on AWS is a separate platform with its own supported models.